While troubleshooting a Zoom support setup, Ravi, a QA analyst, wants the logged records for its stored values and searches beneath `/contact_center/variables` without finding them. In the Zoom Contact Center API, variable logs live on a separate path, `/contact_center/variable_logs`, written with an underscore.

```
GET    /contact_center/variable_logs                  listVariableLogs
GET    /contact_center/variable_logs/{variableLogId}  getVariableLog
DELETE /contact_center/variable_logs/{variableLogId}  deleteVariableLog
```

Ravi lists the logs with the first request, then reads a single log with GET or deletes it with DELETE on the path that includes its ID. If he hoped to insert a test entry or edit an existing one, he would find no call for it: the endpoint inventory in the Zoom plugin of Anthropic's knowledge-work-plugins repository lists no create or update operation for variable logs. The three operations are filed under the Variables tag and use the base URL `https://api.zoom.us/v2`.